**Decision guide: matching a policy question to a policy-starter section**

The policy-starter skill, found in the ai-governance-legal plugin of Anthropic's claude-for-legal repository, asks users to choose the sections of a draft AI usage policy from a numbered checklist. This guide covers sections 3 to 10 and starts from the question the policy needs to answer.

- **Who signs off on a new tool or a new use case?** Choose Approval and review (3). It also sets out how the review request is filed and what the SLA is.
- **Who has to be told about AI use?** Choose Disclosure (4), which addresses clients (for firms), courts, counterparties, employees and end users of an AI feature.
- **Where may confidential, client or privileged data go?** Data handling (5) answers this, along with data residency, vendor retention terms and the training-on-data posture.
- **Who must be trained, and how often?** Training and certification (6) covers both, and the consequences of not completing the training.
- **What counts as an AI incident?** Incidents and reporting (7) defines it and says how to report one and who handles it.
- **What follows a violation of the policy?** Enforcement (8) deals with this and links to the disciplinary framework.
- **How does the policy stay current?** Review cadence and ownership (9) fixes how often it is updated, who owns the updates and how changes are communicated.
- **What do the key terms mean?** The Glossary (10) holds definitions such as GenAI, approved tool, high-risk use, consequential decision and confidential data.

Sections 7 and 8 address different events: the first handles identifying and reporting an AI incident, and the second handles what happens when the policy is violated.